`output-300k-2026-03-24` is a Claude API beta header that raises the output limit for batch requests on Claude Sonnet 5.5. On Claude Sonnet 5.6 the header has no effect. As a result, a Claude Sonnet 5.6 request that sets `max_tokens` (`maxTokens` in the Java and PHP SDKs, `MaxTokens` in C# and Go) above the standard limit returns an error. Code that sends the header should keep batch output within the standard limit.